**Shared utilities in the Long-Horizon Coding Agent Demo**

The onboarding guide for Anthropic's archived Long-Horizon Coding Agent Demo points developers to a set of shared utilities:

- `ALLOWED_BASH_COMMANDS` in `src/config.py` is the canonical command allowlist, and new commands are added there.
- `GitManager` in `src/git_manager.py` is always to be used for git operations instead of raw subprocess calls.
- `GitHubIssueManager` in `src/github_integration.py` carries all GitHub API calls.
- `get_secret()` in `bedrock_entrypoint.py` is used for all AWS Secrets Manager fetches.